**Q: After updating our MCP client, it complains about the issuer in our authorization server's metadata. We changed nothing on the server. Did MCP invent a new rule?**

The rule isn't new, although your client may be enforcing it for the first time. SEP-2468, the Model Context Protocol (MCP) proposal created 2026-03-25 on the `iss` (issuer) parameter, comes with a metadata-validation requirement from RFC 8414 Section 3.3. That requirement restates a MUST that the RFC already contained. The proposal warns that MCP clients that weren't enforcing it may surface latent issuer misconfigurations on upgrade, meaning errors that existed all along and went unnoticed. Look at your server's issuer configuration first. SEP-2468 is Final and kept as a historical record, so the current MCP specification defines what clients must do today.